**Q: Hi! Our team would love an extra button in the Zoom meeting toolbar that runs our own function. Can the embedded SDK do that?**

It can, in Component View, the Zoom Meeting SDK web mode that places the meeting in a DOM element of your page. The Zoom plugin's Embed Meetings guide, part of Anthropic's knowledge-work-plugins repository, adds custom buttons through `customize.toolbar.buttons` in the `client.init()` call. That property is an array of objects, and each object has `text`, `className` and an `onClick` handler. In the guide's example, a button with the text "Info" calls a function named `showInfo()`:

```javascript
await client.init({
  zoomAppRoot: document.getElementById('meetingSDKElement'),
  customize: {
    toolbar: {
      buttons: [
        {
          text: 'Info',
          className: 'info-btn',
          onClick: () => showInfo()
        }
      ]
    }
  }
});
```